Non-tool results sent to a Claude API request with thinking leave the tools and system caches valid on all models. The messages cache depends on the model. Claude Opus 4.5 and later Opus models, Claude Sonnet 4.6 and later Sonnet models, Claude Haiku 5.5, and every Claude Fable and Claude Mythos model preserve thinking blocks by default, so it stays valid. On other models, all previously cached thinking blocks are stripped from context, and messages that follow those blocks are removed from the cache.